**Q: Hooks in Claude Code plugins get `CLAUDE_PLUGIN_ROOT` as an environment variable, so I assumed monitors do too. My monitor script finds nothing there. Is this a bug?**

No, monitors differ from hooks on this point. Claude Code doesn't export the plugin path variables (`CLAUDE_PLUGIN_ROOT`, `CLAUDE_PLUGIN_DATA`, `CLAUDE_PROJECT_DIR`) to a monitor process's environment.

Inline substitution does work: a `${...}` reference such as `${CLAUDE_PLUGIN_ROOT}`, the absolute path of the plugin's installed version, resolves anywhere in the monitor's `command` field. If the script needs a path, write the reference into `command` so it arrives as part of the command line. Wrap the variable in double quotes, as in `"${CLAUDE_PLUGIN_ROOT}"`, so that a path containing spaces stays one word.